**A conversation about adding the Files API to a busy server**

Priya and Tom operate self-hosted Claude Managed Agents. Their agents use dynamic workflows (beta), in which an agent writes a script that starts many agents and merges their results, and the server runs it in the background.

**Tom:** The application team starts using the Files API next sprint. Does our sizing change?

**Priya:** The memory does. Our runs often come near 128 workflow agents at once, the per-server maximum with `scheduler.max_concurrent_turns` at its default. For that kind of load the recommendation is 8 GiB per server, and the Files API adds 1 GiB.

**Tom:** So 9 GiB across the deployment?

**Priya:** It's 9 GiB for each server. The figure is per server.

**Tom:** Should I raise the processor allocation in proportion?

**Priya:** No. The recommendation is 4 vCPUs with or without the Files API. Only memory moves, from 8 to 9.

**Tom:** Production is on Kubernetes. Where does the new number go?

**Priya:** In the server values file. Find `server.resources` and change `limits.memory`. Its companion for CPU is `requests.cpu`, and you can leave that alone because it already reflects 4 vCPUs.

**Tom:** The analytics group has its own installation on Docker Compose, with similar runs, and it's adopting the Files API too. Which key do they edit?

**Priya:** Those two keys belong to Kubernetes. On Docker Compose you size the host, so the machine has to supply the server's 4 vCPUs and 9 GiB.